Server tools all work in requests sent through Claude's Message Batches API. The set consists of web search, web fetch, code execution, MCP connectors, advisor, and tool search. The batch worker, which processes batch requests asynchronously, runs the same server-side agentic loop that the synchronous Messages API uses, so none of these tools is limited to synchronous calls.